Leila manages operations at a publishing house. A Claude project has moved from the nonfiction team to the children's team, and her developer wants a Rust script that reads the project's current labels and then changes them.

Those labels are the project's tags. The Anthropic Rust SDK handles them in a beta organization resource:

```rust
client.beta().organization().apps().projects().tags()
```

It has two methods, and both address the project through `/v1/organizations/apps/projects/{claude_project_id}/tags`. `retrieve(TagRetrieveParams)` sends `GET` to read the tags. `update(TagUpdateParams)` sends `POST` to change them.

Awaiting either call gives the same type, `BetaProjectTags`, so one function in the script can print the result before and after the change. The path identifies the project by `claude_project_id`.